No version of Claude Mythos appears among the models that can take a system instruction partway through a conversation on Claude Platform on AWS. A developer there chooses from Claude Haiku 5.5, Claude Sonnet 5.5, Claude Sonnet 5.6, Claude Opus 4.8, Claude Opus 5, Claude Opus 5.5, Claude Opus 5.6, Claude Fable 5, Claude Fable 5.1 or Claude Fable 5.2. Each of those ten is listed for mid-conversation system messages, sent as a `role: "system"` entry in the Messages API or as a `system.message` event in Managed Agents.